**A developer asks:** Our OIDC discovery endpoint for SPIFFE is only reachable on the internal network. Can Anthropic's `discovery` mode still use it?

**Answer:** It can't. In `discovery` mode, Anthropic itself reads your trust domain's OIDC discovery document, so the endpoint must sit at a publicly reachable HTTPS URL that also satisfies Anthropic's URL field constraints for federation issuers. On SPIRE, the component that serves this endpoint is the OIDC Discovery Provider, a separate service that a default install does not include. To federate with the Claude API, either make that endpoint public over HTTPS or switch the federation issuer to `inline` mode, where you export the JSON Web Key Set (JWKS) and register it directly.